System prompts, permissions, tools and MCP servers are the key concepts that Claude is told to explain to someone whose new Claude Agent SDK project has just been set up and verified. Alongside those explanations, the user receives links to the SDK references: https://docs.claude.com/en/api/agent-sdk/python for Python and https://docs.claude.com/en/api/agent-sdk/typescript for TypeScript. Both the links and the concepts are listed under "Useful resources" in the getting-started guide defined by the `/new-sdk-app` command of the `agent-sdk-dev` plugin in anthropics/claude-plugins-official.